When an owner says "give Maria five more hours" and Maria has 40, the value to send to Gusto is 45, not 5. Sending only the difference would overwrite her hours, because Gusto's `update_payroll` tool replaces existing values, as described by Anthropic's small-business plugin. The procedure is to fetch the current amount with `get_payroll`, work out the full new figure, show the owner both numbers as "40 → 45", and then write the total. The plugin's payroll-prep skill gives Claude this no-delta rule.